**Q: When Anthropic benchmarked output caps for coding agents, what happened if a turn ran into the limit? Did the agent just pick up where it left off?**

No. In the Claude Opus 5.5 and Claude Fable 5.2 runs, hitting the output cap (the limit on tokens the model may generate in one turn) finished that attempt on the spot. Anthropic ran this internal benchmark on roughly 130 repository tasks with a plain Claude API agent loop, and each task got a single attempt. Three caps were tried: 16,384, 64,000 and 128,000 tokens. Read the solve rates with that rule in mind, because one overlong turn was enough to stop work on a task.